For a due-diligence portal, a developer hard-coded step labels such as "Step 1" and "Step 2" because he assumed he couldn't know the agent's plan in advance. The labels rarely match what happens.

Claude Managed Agents (beta) announces the plan. When the agent starts a workflow run, which executes a multi-agent program that the agent wrote, the first event is `workflow_run.created`. It gives the run's name and lists its declared phases:

```json
{
  "type": "workflow_run.created",
  "id": "sevt_01abc...",
  "workflow_run_id": "wrun_01J8XkN5uT3vHpLqRfWdY2",
  "name": "Find change-of-control clauses",
  "description": "Reads each contract and lists those that have the clause.",
  "phases": [
    {
      "id": "wrph_01Kd3a1f3",
      "name": "Read the contracts",
      "description": "Reads each contract for the clause."
    },
    { "id": "wrph_01Kd3b7c9", "name": "Reconcile the findings", "description": null }
  ],
  "processed_at": "2026-10-09T14:01:45Z"
}
```

He can build the step list from `phases`. The second phase shows that a `description` may be `null`, so the rendering code must allow for it.